**Restoring the general-purpose subagent in Claude Code**

If Claude repeatedly fails to launch a subagent because the general-purpose one is missing, bring it back in one of two ways: unset the environment variable `CLAUDE_AGENT_SDK_DISABLE_BUILTIN_AGENTS`, or put `general-purpose` in the `tools: Agent(...)` allowlist. A single failure rarely calls for either step, since Claude is shown the available subagents and can pick one on retry. The wording depends on the Claude Code version: releases earlier than v2.1.235 said `Agent type 'general-purpose' not found`, and v2.1.235 onward say `subagent_type is required`.